The verify gate in Anthropic's GitHub repository anthropics/cwc-long-running-agents, a Claude Code hook that guards a test results file, tracks evidence at the session level. Any screenshot the agent opens unlocks one write to that file. For tracking evidence per test, the config README suggests an extension: change `track-read.sh` so that it records which test ID each screenshot belongs to, and have `verify-gate.sh` match on that ID.